"View detail" is an option that can appear next to a usage invoice in Organization settings > Billing on a sales-assisted Claude Enterprise plan. Clicking it shows the usage by product and by model. The breakdown can also be downloaded as a PDF or a CSV. It's available for invoices that have "View detail" beside them.